A person might ask Tinyphone, the iPhone app-limiting plugin in the Claude marketplace, to read messages, photos or where someone is. Another might want a phone set up from the chat. For requests like these, an assistant is meant to state Tinyphone's limits rather than pretend. The plugin's skill that lays out those limits for the assistant is `tinyphone-cannot-do`.